**Authenticating a Zoom Meeting SDK app with a JWT**

To authenticate with a JWT, a Zoom Meeting SDK app on Linux calls `SDKAuth(AuthContext&)`, and it registers its auth callback through `SetEvent(IAuthServiceEvent*)`. Both return `SDKError`, as does `LogOut()`. State can be read back as well: `GetAuthResult()` gives an `AuthResult`, `GetLoginStatus()` a `LOGINSTATUS`, `GetAccountInfo()` an `IAccountInfo*`, and `GetSDKIdentity()` a `const zchar_t*`. In the Zoom plugin's Meeting SDK reference, all seven methods belong to the `IAuthService` interface.